**Does zero data retention cover requests that include a JSON schema?**

*I see "qualified" next to ZDR for Claude structured outputs. Qualified how?*

Eligibility for zero data retention (ZDR) is qualified in two ways. First, restrictions apply to Covered Models. Second, one item is cached: the JSON schema that you send, which is kept for up to 24 hours since its last use. Your prompts are not stored, and neither are Claude's outputs. The clock runs from the last use of the schema, not from the first time you sent it. Strict tool use (tools with `strict: true`) falls under the same terms, since it runs on the same grammar pipeline as JSON outputs.